Amazon Bedrock (bedrock-runtime) supports async tools, the Messages API feature for answering a slow tool call early and sending the outcome later, on 13 models. The list is Claude Fable 5.2, Claude Mythos 5.2, Claude Fable 5.1, Claude Mythos 5.1, Claude Fable 5, Claude Opus 5.6, Claude Opus 5.5, Claude Opus 5, Claude Opus 4.8, Claude Sonnet 5.6, Claude Sonnet 5.5, Claude Sonnet 5, and Claude Haiku 5.5. Claude Mythos 5 isn't included. Access is through InvokeModel only, not Converse, and AWS GovCloud is excluded.